**I attached a Google Doc to my chat, then fixed a few paragraphs in Drive. Claude still quotes the old text. Isn't it synced live?**

A Drive file attached to a Claude chat isn't live. Claude works from a copy made at the moment you picked the file, so the paragraphs you fixed in Drive afterward aren't in that copy.

There are two ways to get the edited version in front of Claude. You can add the file again in a later message, which makes a new copy. Or, if the Google Drive connector is turned on in that conversation, you can ask Claude to read the file from Drive.